Middle segments become difficult to compare once a stacked bar carries many categories. Grouped bars or small multiples are the suggested replacements for that situation. The warning is listed under "When NOT to Use Certain Charts" in the data-visualization skill, which Anthropic publishes as part of the Data Analyst plugin (`data`) in its GitHub repository anthropics/knowledge-work-plugins.